A QA engineer inherits a service with patchy test coverage. When the Claude Security plugin for Claude Code suggests a fix, she needs to know whether her team's own tests ever touch the changed lines, or whether the checking was done with throwaway code.

The answer is the `untested` field in `patches.json`, the fix job's working record. On any unit with status `patch_written` it is required and must be true or false. It is `true` when no test in the project's own suite exercises the patched code. An ad-hoc harness put together by the verifier does not count as such a test, so a patch checked only that way is still marked:

```json
"untested": true
```

When the value is true, the patch file's comment header includes a coverage notice, and the `PATCHES.md` index flags the coverage caveat.